Keeping a Claude Code plugin eval suite affordable matters because each run and each judge grader is a real model call, counted against your plan's usage or your API bill. Squeezing `max_turns` and `timeout_seconds` in each case is not the recommended way to do it, as tasks that need more room then hit the turn cap or time out. Set the cost ceiling by passing `--max-cost-usd` to `claude plugin eval` instead.